A developer signed in to their organization who uses a plugin from a marketplace the organization added on claude.ai, or from a default marketplace hosted by claude.ai itself, keeps that plugin's `allowed-tools` pre-approvals outside the managed-only restriction. No `extraKnownMarketplaces` entry is needed for this, and having one changes nothing. Plugins from a marketplace of a member's personal uploads get no such treatment. This rule holds in Claude Code v2.1.284 or later and is an exception to the `allowManagedPermissionRulesOnly` setting.